**Running a published MCP server from a Claude Code plugin**

When the Model Context Protocol (MCP) server a Claude Code plugin needs is distributed as an NPM package, the plugin can start it through npx. For the package `@modelcontextprotocol/server-filesystem`, the entry reads:

```json
"command": "npx",
"args": ["-y", "@modelcontextprotocol/server-filesystem", "/path"]
```

The arguments are the `-y` flag, the package name and a path. Claude Code runs the result as a local child process, which makes it a stdio server, and NPM packages are one of the stdio use cases listed in the plugin-dev plugin's mcp-integration reference.